Fatima, an account executive, connected her Drive to her own claude.ai account. In a Slack channel she wants Claude to pull figures from one of her documents for a task of hers, and she has been pasting the numbers in manually.

Claude Tag can use a user's personal connectors, the ones set up in that user's own account, inside a channel. Two conditions apply: it does so for that user's own tasks, and only after the user allows it. Once Fatima allows it, Claude can use her Drive connector for her request.

That work runs with Fatima's permissions and is recorded under her name. Her personal connector also doesn't become part of the channel's configuration, which stays separate and applies per scope.